**`system` and `tools`: timing rule for prompt-shrinking edits**

`system` holds the instructions of a Claude API request, and `tools` holds its tool definitions. Changes that shrink a prompt, such as cutting unused instructions, deferring tool definitions or adding a tool that returns less data, are edits to these two fields. Make them between conversations, never partway through one. A change to the tools, or an edit to anything already sent, can restart the prompt cache, the stored prefix that later calls read without reprocessing it.